**Citations and zero data retention**

For zero data retention (ZDR), the data handling status of the Claude API's citations feature is Eligible, with one qualification: restrictions apply to Covered Models. Citations return the passages in supplied documents that support Claude's claims. The eligibility applies to the Messages API endpoint, `/v1/messages`. Although citations are available on every model, the ZDR status is not free of restrictions for every model, because Covered Models are treated differently.